**Same Claude models, both reached through AWS. Do Amazon Bedrock and Claude Platform on AWS treat prompts and outputs differently?**

They do, because a different company processes the data on each.

With Amazon Bedrock, the data processor is AWS. Anthropic does not retain inference inputs or outputs, and Anthropic's Zero Data Retention (ZDR) program does not apply there.

With Claude Platform on AWS, Anthropic processes inference data as an independent data processor. ZDR is available on request through your Anthropic account representative.

One rule spans the two platforms: the data retention requirement for Covered Models, a group of models that includes Claude Opus 5.6, applies on Bedrock and on Claude Platform on AWS alike. Staying on Bedrock therefore doesn't exempt a Covered Model from that requirement.